The DocuSeal plugin for Claude is, in the words of its Claude marketplace listing, "Built for teams that need fast, simple e-signatures without leaving their workflow." That statement of the intended audience is the listing's own claim. The plugin handles document templates, sending documents for signature and tracking submissions, with each of these done through Claude.